**Reaching legal data and working in the background**

Giving Claude access to research platforms, e-discovery, productivity tools, contract lifecycle management (CLM) and document management systems (DMS) is the job of MCP servers listed per plugin in `.mcp.json`; Claude for Legal calls these connectors. Work that should happen in the background on a schedule or an event, ending in a written file or a channel post, is handled differently. The docket watcher, reg-change monitor and renewal watcher are examples, and Claude for Legal keeps them as agents in `<plugin>/agents/`.